A music-streaming company's agent loads a year of listening history into one script while three others build playlists. A playlist script vanishes, and the developer spends an hour hunting for a leak in it.

The culprit may be elsewhere. In Claude Managed Agents with async tools (beta, header `managed-agents-2026-04-01`), where tool calls come from scripts, the server caps the memory that a thread's open scripts use together. Every script counts, along with its data and its open calls. Past the cap, the server ends one or more scripts, closes their open calls, and gives the agent an error. The script that ends might not be the one that passed the limit.

The cap can also be lower while other threads or sessions use a lot of memory. Look first at the history script, and have it hold less data at a time.